Notion MCP is listed by the claude-automation-recommender skill (claude-code-setup plugin, anthropics/claude-plugins-official) as best for a Notion workspace used for documentation. The skill's reference file places this Model Context Protocol (MCP) server in its Communication group and gives three triggers. If a team keeps its docs in Notion, the example use is reading and updating pages. For a knowledge base, it is searching documentation, and for meeting notes, it is creating summaries.